**Someone mentioned a "data commons" for community lenders that Pacific Community Ventures started. What is it, and is there a model built on it yet?**

The data commons is a shared pool of lending data from community development financial institutions (CDFIs) across the country, which Pacific Community Ventures (PCV) launched in June 2026. PCV invited CDFIs to contribute de-identified historical data so that, brought together, it reaches adequate data volume. The model was still a future step when Chief Data Officer Sachi Shenoy described the effort that month: once the data is in the commons, PCV plans to train a much larger predictive financial model on the combined data sets.